Order matters when a Bedrock workload runs on an older Claude model and its owners want the newer Claude API version. Switch the calls from the model numbered 4.6 or lower to a Claude 4.7 or later model first, and change the API version afterward. The reason is availability: Amazon Bedrock serves API version `2026-10-21` to Claude 4.7 and later models and to no earlier ones.